What information is exchanged and how it gets sent are two distinct concerns in the Model Context Protocol (MCP). `CallToolRequestParams` answers the first, since it defines a payload without regard to transport. The JSON-RPC `CallToolRequest` object answers the second, as a wrapper specific to one protocol. These are called the data layer and the transport layer respectively, a division set out on 2025-08-08 in SEP-1319, whose status is Final.